A front-end developer at a staffing agency is building a small admin dashboard for Claude Tag. She gave every row an Edit button, and in one table she cannot find a method to wire it to. That table holds the targets of a Claude Tag bundle. In the Anthropic Python SDK, the beta resource `client.beta.organization.claude_tag.bundles.targets` has four methods: `create`, `retrieve`, `list` and `delete`. It has no `update`. This differs from two sibling resources on the same bundle, `credentials` and `domains`, which both include `update`. The dashboard can therefore keep Edit on its credential and domain tables, while the target table offers only adding, viewing, listing and removing.